Credential and account problems each return their own authentication result in Zoom's Windows Meeting SDK. An account without the SDK enabled gets 4, `AUTHRET_ACCOUNTNOTENABLESDK`, and the Zoom plugin's guide says to enable it. An account that does not support the SDK gets 3, `AUTHRET_ACCOUNTNOTSUPPORT`. If the SDK key or secret is incorrect, check that the app credentials match; the result is 2, `AUTHRET_KEYORSECRETWRONG`. If it is empty, confirm that the JWT token string has content; the result is 1, `AUTHRET_KEYORSECRETEMPTY`. Successful authentication returns 0, `AUTHRET_SUCCESS`.